**A complete first launch: environment, session, message**

Kwame has already created a coordinator agent for planning community garden seasons. He now needs the exact Python calls that give it a place to run and its first assignment.

With Claude Managed Agents, he first creates an environment, here an `anthropic_cloud` one with unrestricted networking. He then creates a session that points to the agent and the environment and carries the opening message in `initial_events`:

```python
BETAS = ["managed-agents-2026-04-01"]

env = client.beta.environments.create(
    name="garden-planning",
    config={"type": "anthropic_cloud", "networking": {"type": "unrestricted"}},
    betas=BETAS,
)

session = client.beta.sessions.create(
    agent=coordinator.id,
    environment_id=env.id,
    title="Spring planting plan",
    initial_events=[
        {
            "type": "user.message",
            "content": [{"type": "text", "text": "Plan the spring beds."}],
        }
    ],
    betas=BETAS,
)
```

The message's `content` is a list of blocks, with one text block in this case. Both calls carry the beta header, and `initial_events` requires `anthropic>=0.118.0`. The non-empty list starts the agent working in that same call.